Marcus, a museum educator drafting a school lesson, has a passage that blends the wording of several nineteenth-century articles and is not a direct quotation from any of them. How should it be labeled? The social studies rules in Anthropic's `k12-lesson-plan-creation` skill cover this case. When Claude writes an excerpt that paraphrases or composites period language instead of quoting a specific document verbatim, it is told to set the `origin` field of the `source_card` block, the card that presents a document to students, to this form:

```
"adapted from <publication>, <year>"
```

The stated reason is that the card should be honest about provenance. Such an excerpt cites the collection, not a page number. Page-precise citations like "p. 254" belong only on text quoted verbatim from that page, and every quotation is attributed to the document it actually comes from.